**Tool activity that a pause leaves open**

MCP and custom tool calls that were already sent can finish after an agent is paused on a self-hosted Claude Managed Agents server, even when the session history labels them interrupted. Your application can also begin a custom tool call at `paused`, so stop the application and check the tool's own records. Two further cases call for the same records check: MCP tool listings can retry, and web searches and fetches can run without showing up in the history.